**Got a template for laying out eval inputs in markdown?**

For an eval of a Claude-powered app, the default review file opens with a table listing `id`, `tags`, `expected` and the path of any attached file. After the table, every case gets its own section with the input text in a fenced block:

````markdown
| id | tags | expected | file |
|----|------|----------|------|
| 1 | billing | escalate | files/invoice.pdf |

## 1
```
Why was I charged twice?
```
````

Make each fence longer than any run of backticks in that case's text, and include all of the inputs. If the app's owner already has a viewer or convention for prompts, use theirs.